`BetaManagedAgentsAgentCustomToolUseEvent` asks a C# client of Claude Managed Agents (beta) to handle a custom tool, one that the client's own code runs. The evaluated permission sets the response. On "allow" the client runs the tool at once; on "ask" it gets approval and sends a confirmation; on "deny" it does nothing, since the server answers a denied call. Any other value throws. `Run`, `Approve` and `Confirm` are your own helpers, and `approved` holds allowed calls.

```csharp
string? permission = e.EvaluatedPermission?.Raw();
if (permission == "allow") await Run(call);
else if (permission == "ask")
{
    bool allowed = Approve(call.Name, call.Input);
    if (allowed) approved[call.ID] = call;
    await Confirm(call.ID, allowed);
}
else if (permission != "deny")
    throw new InvalidOperationException($"Not running {call.ID}: its permission is '{permission}'");
```